Before reporting that a Skills-generated workbook or deck is ready, Python code can test whether the file was really retrieved. In the Claude Cookbook's financial Skills notebook, the helper `create_skills_message` returns download results as its second value, and two conditions gate the success message: at least one result exists, and the first result has a true `"success"` field. Just ahead of that test, the results go to the notebook's `print_download_summary` utility.

```python
print_download_summary(ppt_results)
if len(ppt_results) > 0 and ppt_results[0]["success"]:
    print("Executive presentation created successfully!")
```